**What thinking budget should I pick for adaptive mode?**

*Been using extended thinking for a while and I know the drill: choose a token budget. What's a sensible value once I switch the type to adaptive?*

There is no value to choose. Adaptive thinking has no fixed thinking budget and takes no `budget_tokens`. Claude determines for each request whether to think and for how long, so hard requests get more reasoning and routine ones stay fast. In a Messages API request, the setting looks like this:

```json
{"thinking": {"type": "adaptive"}}
```

Existing code that sets `budget_tokens` has to be migrated, and Anthropic's Extended thinking migration guidance covers how. Once you're on adaptive thinking, effort is the main control: its levels, from `low` to `max`, change how often and how deeply Claude thinks.